**A timer line at the top of the prompt**

One tempting design keeps a single line early in a Claude conversation, such as seconds used out of seconds allowed, and overwrites it on every turn. Each overwrite alters content that prompt caching had stored, so the cached prefix no longer matches. The working design leaves history alone and adds a fresh reading after the most recent user message. Appended that way, the elapsed-time clock informs the model of time spent against the limit while the cache keeps matching.